A game developer asks Claude to find every script that mentions a certain sprite. Claude searches, and she has been retyping the resulting paths into VS Code's file picker to open each one. A bare number beside the search also left her unsure whether it meant files or matches.

The searches come from Grep and Glob, Claude Code's tools for searching text and finding files by pattern, and each call shows as a row in the Claude Code extension for VS Code. Claude Code 2.1.336 (December 3, 2026) improved these rows in the extension's new look. Files that were found appear beneath the row as links she can open, and each count states what it is counting. She needs the new look and version 2.1.336 or later to see this.